**Seeing every Message Batch in a Workspace**

A developer who has sent several batches of Message creation requests to the Claude API may want to see all of them, for example to find the one submitted last. Because the API returns batches with the newest ones at the start, that batch comes ahead of the older ones. The listing covers all Message Batches within a Workspace. The request that produces it is:

```
GET /v1/messages/batches
```

This endpoint is named List Message Batches.